Of the four fields that a Claude Managed Agents (beta) agent update overwrites with the value sent, two can be emptied and two can't. An agent always keeps a `name` and a `model`; those can only be swapped for other values. The system prompt and description, held in `system` and `description`, are removed by passing `null`, written as Go `param.Null[string]()`, Rust `Nullable::Null`, Java `Optional.empty()`, Ruby `nil` or Python `None`. This Python call removes the system prompt:

```python
client.beta.agents.update(agent.id, version=agent.version, system=None)
```